Metrics in the `.atlan-analytics/` folder have a dedicated skill in Analytics Agent, the plugin made by Atlan for the Claude marketplace. A user might want a metric's details, its SQL or its checks, a view of what is ready, a save, or a new workspace. These requests, as well as setting up, resuming or handing off metrics on the user's data, go to `analytics-build`.